**Is the `anthropic-version` header mandatory when I list Workspace members with the Claude API, and what value should I put there?**

For the List Workspace Members endpoint, `anthropic-version` is an optional header whose value is a string. That endpoint is `GET /v1/organizations/workspaces/{workspace_id}/members`, found among the Claude API's beta organization endpoints. Anthropic's example request for it does send the header, with the value `2026-10-21`, alongside the API key:

```bash
curl https://api.anthropic.com/v1/organizations/workspaces/$WORKSPACE_ID/members \
    -H 'anthropic-version: 2026-10-21' \
    -H "Authorization: Bearer $ANTHROPIC_API_KEY"
```

If you include it, `anthropic-version: 2026-10-21` matches that example exactly.